First-contact resolution rate is the percentage of support tickets resolved during the first interaction with the customer. Industry benchmarks typically run from 70 to 75 percent, and top performers reach 80 percent or higher. Average handling time is how long a ticket takes to resolve from start to finish. Its benchmarks vary widely by industry and complexity, but many organizations aim for under 24 hours on non-critical issues. Both metrics can help evaluate ticket routing with Claude.